**A plugin we deploy adds a command-line tool to the Chat sandbox. I assume I have to copy all of its hosts into our egress allowlist?**

No. In Chat in Claude Desktop on third-party (3P), a command-line tool that a plugin adds to the advanced file analysis sandbox (the local VM where Claude runs code against attachments) can reach the hosts that its plugin declares. Those hosts don't need entries in `allowedEgressHosts`, and the tool reaches them even when that list is unset or empty.

The exception covers the plugin's tool. Other sandbox commands are limited to the hosts in `allowedEgressHosts`, and with an unset or empty list they have no allowed host at all. Network access from this sandbox requires Claude Desktop 2.42304.0 or later.